`find-contacts` is the search skill in Contact Manager for GoHighLevel, a plugin from MakeBox AI in the Claude marketplace. It searches GoHighLevel contacts by name, phone, email, tag, city, source, owner, date or the user's own fields. The skill also builds segments and gives a count with them.